"Competitive teardown and heuristic audit" is a design use case from Claude Academy, built for Claude Cowork and listed at about 10 minutes. It walks a designer through having Claude score competitor product flows against usability heuristics, which are named rules for judging an interface. The result is a scored teardown in which the findings are backed by evidence from source files the user supplies, such as screenshots of competitor flows.